Diagnosing a failed delivery to an Anthropic OpenTelemetry destination cannot rely on the error message to show what the endpoint sent back. The response body is never included, and neither is any header value, network address or TLS detail. For the likely cause behind each message, the OpenTelemetry export guide is the reference. The message in question is `last_error`, which the `anthropic_telemetry_destination` data source in Anthropic's Terraform provider returns under `delivery_health.traces`.